# Postmortem: a compaction split landed on a system message

**Setting.** In this example incident, a research assistant ran on the Claude API with `claude-opus-5-5`, using compaction (beta, header `compact-2026-09-04`). This model has preserved thinking, so it runs a prefix check that compares earlier thinking blocks with the conversation that produced them. The team set `thinking.block_binding.prefix_mismatch_behavior` to `"error"`, which needs the `thinking-binding-controls-2026-08-01` beta header.

**Symptom.** Compaction succeeded. The next request, which held the block and the kept turns (the turns after the block), returned a 400 error saying a thinking block was bound to a different conversation.

**Cause.** The code cut the history by message count, and the first kept message turned out to be a mid-conversation `role: "system"` entry. The API merges such a message into the last summarized message. It does the same when the first kept message shares a role with the last summarized one.

**Why the error came late.** A broken condition doesn't make the API reject the compaction block. The kept thinking is what fails, on the first later request that sends it. A compaction request can fail earlier in other cases: it runs the prefix check on the thinking blocks it carries, so an edited message or a changed `system` or `tools` can fail it, with `prefix_mismatch_behavior` deciding the outcome.

**Rejected fix.** Deleting the system entry would leave a gap. Kept turns must directly follow the summarized messages, unchanged, with no message skipped or added between them, and summarized messages must not be resent.

**Adopted fix.** The assistant now compacts exactly the `messages` of a request it already sent. The kept turns begin with Claude's reply to that request.